A private equity associate needs a target set against similar listed companies. On one deal she has her own list of rivals; on another she has none. The IB/M&A reference of the S&P Global tear-sheet skill, in anthropics/financial-services on GitHub, covers both cases for trading comps, the table of peer multiples and operating metrics. If the user provides comparable companies, Claude is told to query each one:

```
[Comp company] enterprise value EV/Revenue EV/EBITDA revenue growth EBITDA margin
```

If the user provides none, Claude uses the competitors tool to identify 3-5 public peers, then pulls EV/Revenue (NTM), EV/EBITDA (NTM), revenue growth % and EBITDA margin % for each. The NTM figures are forward multiples, as opposed to trailing ones. The peer data is then written to `/tmp/tear-sheet/peer-comps.csv`.